A maintenance lead asks for a diagnosis and dreads getting back only a filename to hunt down. He wants to read the result where he asked for it.

The breakdown-diagnosis skill in Anthropic's Claude for Manufacturing plugin tells Claude to print every document it produces in the reply, in full. The person reads the reply, and "a document only on disk has been neither seen nor checked." Saving a copy as well is fine, as Word or Excel and never as `.txt`. A file instead of the reply is not acceptable.

Records meant for other skills are treated differently: a record handed to another skill is saved and summarised, never pasted as raw YAML. When an approval needs a name, Claude asks for it and never takes it from the account. The skill points to `../../shared/replies.md` for these rules.